Three nightly runs in a row, a farm-equipment maker's session export has ended in a 503. The developer has backoff in place, logs only the status code, and wonders whom to tell.

For 503s from the Compliance API local session endpoints (sessions run on users' machines), recurrence across runs is the point at which to contact the Anthropic representative, including the `request-id` response header. The logger needs to keep that value, for example in Python:

```python
log.error("503 request-id=%s", resp.headers["request-id"])
```

One case has an extra condition. If the organization uses a customer-managed encryption key and the recurring message is `Captured content is temporarily unavailable. Try again shortly.`, the key's status gets checked first in the key management service. Escalation is appropriate only if the error continues while that key is usable. Service-wide incidents are listed at status.anthropic.com.